Filling in the container settings for a library's interlibrary-loan assistant, an engineer has one value left to place: the secret that lets the server trust incoming agent notifications. He was about to invent a variable name and pass the value through three Java classes.

The Anthropic Java SDK already defines the name. A client created with `fromEnv()` reads the secret for verifying Claude Managed Agents (beta) webhooks, the event notifications sent to a server, from the environment variable `ANTHROPIC_WEBHOOK_SIGNING_KEY`. With that variable set, `UnwrapWebhookParams` can be built from just the body and the headers.

```java
var client = AnthropicOkHttpClient.fromEnv(); // reads ANTHROPIC_WEBHOOK_SIGNING_KEY

var webhookEvent = client.beta().webhooks().unwrap(UnwrapWebhookParams.builder()
    .body(rawBody)
    .headers(Headers.builder().putAll(requestHeaders).build())
    .build());
```

`unwrap` then checks the signature and timestamp and parses the event, or throws `AnthropicWebhookException`. The body passed in is the one received, not a re-serialized copy.